**Q: I'm new to administering Claude Code. Where do I create settings for just one group, without rebuilding our whole policy from scratch?**

On claude.ai, open **Organization settings > Claude Code > Managed settings**, which needs the Owner or Primary Owner role. Click **Add configuration**, pick the group, and choose a starting point. Then edit the configuration and save it.

To avoid rebuilding, start from a copy of your organization-wide configuration. That keeps what members have today and lets you change only the few settings that differ. Group configurations require an Enterprise plan, aren't available yet with HIPAA enabled, and can only be added for a group that already exists.